**Sizing a skill's folder before serving it to Claude**

Suppose an MCP server developer wants to bundle templates such as `templates/form.md` alongside a skill's `SKILL.md`. The folder can hold no more than 512 files, and the skill has to stay within 16 MiB. That pair of numbers is the limit on an individual skill when an MCP server delivers it to Claude with the MCP Skills extension. It is distinct from the server-wide list limit, which is 100 skills and 512 KiB.